# Review notes: a pull request produced with Claude Code

A senior engineer left these notes for a teammate who had recently started using Claude Code.

**How I read it.** I pasted your PR URL into Claude Code and asked Claude to walk me through the diff. That is all it takes to review someone else's work there.

**What went well.** You used one request for the whole job:

```
fix the off-by-one, commit with a conventional commit message, and open a PR.
```

Claude Code handles the full git flow from an instruction like that, covering branches, commits with conventional messages, and pull requests with a proper summary. Keep doing this.

**Read the diff before the commit.** You told me you hadn't looked at the changes. Claude can be confidently wrong, so review diffs before committing. You can also ask "look at my working diff and tell me what looks risky" at that stage.

**Verify the critical path.** One edit lands in the auth module, which is a critical path for us, so verify that change yourself. Think of Claude Code as a sharp junior colleague, and don't treat its output as an oracle's answer.

**Plan first on multi-file work.** This change touched several files. For anything like that, start in plan mode, the permission mode where Claude proposes and you approve before anything changes. You would have seen the full proposal before a single file moved.

**Run `/init`.** You mentioned skipping it in this repository. Run it early so that Claude reads the project, because context compounds over the work that follows.